# Worked example: project tag keys, values and tags with the Anthropic Go SDK

An administrator wants to see the organization's project tag keys, add a value to one key, and then update the tags on one Claude project. The Anthropic Go SDK covers this with three beta services under `client.Beta.Organization.Apps`. The params variables in the code are assumed to be filled in already.

First come the keys. `ProjectTagKeys` has just two methods of its own, and both only read:

```go
keys, err := client.Beta.Organization.Apps.ProjectTagKeys.List(ctx, keyListParams)
key, err := client.Beta.Organization.Apps.ProjectTagKeys.Get(ctx, projectTagKeyID, keyQuery)
```

`List` requests GET /v1/organizations/apps/project_tag_keys and yields `*pagination.PageCursor[anthropic.BetaProjectTagKey]`. `Get` requests GET /v1/organizations/apps/project_tag_keys/{project_tag_key_id} and yields one `*anthropic.BetaProjectTagKey`.

Values sit one level down, at /v1/organizations/apps/project_tag_keys/{project_tag_key_id}/values, and here a value can be created:

```go
value, err := client.Beta.Organization.Apps.ProjectTagKeys.Values.New(ctx, projectTagKeyID, valueParams)
values, err := client.Beta.Organization.Apps.ProjectTagKeys.Values.List(ctx, projectTagKeyID, valueListParams)
```

The POST from `New` produces a `*anthropic.BetaProjectTagValue`, and the GET from `List` produces `*pagination.PageCursor[anthropic.BetaProjectTagValue]`. Both calls are given the ID of the key.

The last step moves to the project, so the identifier changes to `claudeProjectID`:

```go
before, err := client.Beta.Organization.Apps.Projects.Tags.Get(ctx, claudeProjectID, tagQuery)
after, err := client.Beta.Organization.Apps.Projects.Tags.Update(ctx, claudeProjectID, tagParams)
```

These two share the path /v1/organizations/apps/projects/{claude_project_id}/tags, with GET for the read and POST for the update. Since each returns `*anthropic.BetaProjectTags`, `before` and `after` have the same type.